`feedbackSurveyRate` is the Claude Code settings key used to turn off the session survey from a settings file. It is separate from the switches for usage metrics and error reports. Those are environment variables (`DISABLE_TELEMETRY`, `DISABLE_ERROR_REPORTING` and `CLAUDE_CODE_DISABLE_NONESSENTIAL_TRAFFIC`) that go in the `env` key or in the shell, whereas the survey has this settings key.